**How an MCP tool gets called**

When a task in Claude Code requires an action or a data lookup that a connected MCP server provides, the decision to call the tool is Claude's. A person can request that Claude use a particular tool, yet cannot trigger it as a command. Claude knows what is on offer because it reads the text attached to every tool, the tool description, and it makes the call at the point where the work needs that tool.